Drug and device development calls for study reports, validation documentation and compliance forms throughout the process, and generating these with proper citations is the role of Bluenote's technical documentation agents. Finding critical data points, research findings and regulatory requirements across hundreds of pages is a separate task, done in minutes instead of hours according to Anthropic's case study, and it falls to Bluenote's document processing agents. Both agent types are built using Claude.